**How do I recover when the Messages API refuses async tools mid-session?**

*A running Claude Managed Agents session with async tools (beta) streamed `model_request_failed_error`. Is that tied to async tools, and what's the recovery?*

The type alone doesn't say, because other failed model requests are reported under `model_request_failed_error` too. One cause worth checking in an async tools session is that the Messages API refuses async tools, either for the model that the thread uses or for your organization.

If that's what happened, recover in two steps:

1. Interrupt the agent, which ends its open scripts.
2. Create a new session without async tools. If the model was the cause, you can create the new session with a supported model instead.